A nightly job at a translation agency keeps local copies of glossary notes held on AWS. To find out what changed, Ingrid's script downloads the whole text of every note and compares it with yesterday's copy, although most notes are identical.

The beta memory store API on Amazon Bedrock offers a lighter check. Each note is a memory, a text document at a path inside a memory store, described by a `BetaManagedAgentsMemory` object. Two of its fields are always set: `content_size_bytes` and `content_sha256`. They are present even under `view=basic`, where `content` itself is `null`, so changes can be detected without fetching the content. Ingrid saves both values next to each memory's `id`. On the next run she compares them with the current values and retrieves the text only for memories where they differ.